**Q: The provider behind our LLM gateway gives us 1M tokens on a model, yet Claude Desktop acts as if it has 200K. Where do I tell it otherwise?**

You declare the larger context window, and the place depends on how Claude Desktop gets its models:

- **Models listed in `inferenceModels`**: set a larger context window for the model there.
- **Models that the app discovers from your gateway**: mark the model as supporting 1M tokens in the gateway's model list, and set `modelPrefer1mContext`.

Repeat this for each model that the provider serves at 1M tokens but a session assumes 200K for. Where you use `supports1m` or mark the model, the gateway must also accept `context-1m-2025-08-07` in the `anthropic-beta` request header. A Claude apps gateway is an exception to the first route, since its policy's `desktop` block doesn't accept `inferenceModels`.